**My subagent paused because the budget ran out, yet the session's idle event didn't say `budget_reached`. Is that a bug in Managed Agents?**

It can be expected behavior. In a multiagent Claude Managed Agents session, the webhook `session.thread_idled` fires for child threads only, either when a subagent thread is waiting for input or when it is paused because the session reached its budget cap.

Normally, when the whole session pauses at the cap, a `session.status_idled` webhook fires too, and the event stream's `session.status_idle` event carries `stop_reason: budget_reached`. The exception applies when another thread is waiting on a tool ask. That pending ask outranks the cap at the session level, so the session-level signal does not report the budget. Check whether a different thread has a tool ask outstanding.